**Q: Where does the advisor go? I'm filling in `subagents.predefined_agents` for a Claude Managed Agent and can't find an entry shape for it.**

There isn't one, because an advisor is not a roster entry. The advisor, a model that the agent consults mid-turn, has its own `advisor` member in the `multiagent_20261001` block (beta). In Python, with `reviewer` as a stored agent and `advisor_model` holding your chosen advisor model:

```python
multiagent={
    "type": "multiagent_20261001",
    "subagents": {"type": "enabled", "predefined_agents": [reviewer.id]},
    "advisor": {"type": "enabled", "model": advisor_model},
    "workflows": {"type": "disabled"},
},
```

The roster holds only agents to delegate to: bare ID strings, agent references and `{type: "self"}`. On Amazon Bedrock, advisor models are not available, and `multiagent` accepts only the `coordinator` type.